**I manage our company's Claude Team account, and our researchers keep asking for Claude Science. Where do I switch it on, and can anyone do it?**

Go to Organization settings > Claude Science, at claude.ai/admin-settings/claude-science. On Team and Enterprise plans, the person who turns it on needs to be an Owner or a Primary Owner. If you hold neither role, pass the request to someone who does.

Claude Science is a beta feature that adds research tools to Claude, including writing and running analysis code, searching scientific databases, and connecting to remote compute. It is still rolling out across plans. Your researchers use it at claude.ai/science, a different address from the settings page.